While comparing his company's policy with a colleague's newer template, an IT administrator named Kenji saw that the goal-related tool had a different name. He wondered whether his older rules had silently stopped matching.

They had not. In Claude Desktop v6.6395.0 (2026-11-17), the tool name `SetGoal` took the place of `ProposeGoal` in two managed configuration keys for Claude's built-in tools: `builtinToolPolicy` and `disabledBuiltinTools`. Entries that said `ProposeGoal` were still accepted.

Kenji therefore had no emergency edit to make. A `ProposeGoal` entry in either key continued to work in that release. When writing new entries for v6.6395.0, the name to use was `SetGoal`, and he could rename the existing ones during his next routine policy change. The rename covered both keys equally.